Knowing which groups exist and knowing who belongs to them are separate permissions in Claude's Compliance API. Group membership and user listings call for `read:compliance_user_data`. The groups themselves, along with organization names, types, and roles, count as organization metadata. That metadata, and the effective settings in force for organizations under a Claude Enterprise parent organization, are read by a Compliance Access Key holding `read:compliance_org_data`.